**Lifetime of the Sign in with Claude authorization code**

The authorization code is the one-time value that `auth.claude.com` returns in the callback's `code` parameter after a user approves an app in Sign in with Claude (beta). It has two limits: it works once, and it expires after 5 minutes. After the `state`, `iss` and `error` checks pass, the back end should trade it for an ID token at `https://auth.claude.com/v1/oauth/token` right away.

```python
code = params["code"]  # single-use, expires after 5 minutes
```

In this Python line, `params` holds the callback's query parameters.